**I gave Claude just the key names for my JSON (priority, symptoms, follow_ups). What else should the prompt say about them?**

Add a short description beside each key. List the allowed values for a categorical field, mark which fields are lists, and name the keys inside nested objects. A customer-feedback prompt does it this way: `"sentiment" (positive/negative/neutral)`, `"key_issues" (list)`, and `"action_items" (list of dicts with "team" and "task")`.

Applied to your bug triage keys:

```text User
Output in JSON format with keys: "priority" (high/medium/low), "symptoms" (list), and "follow_ups" (list of dicts with "owner" and "step").
```

This is the prompt-only route. When the JSON must follow a schema and you need no extra flexibility, use the Claude API's structured outputs feature instead.